# Worked example: dragging a mixed selection into a Cowork project

Sam keeps a Cowork project in Claude Desktop with two folders, `Budget` (the first folder) and `Receipts`. He drags four items into the project at once.

1. **`notes.txt` from his desktop.** Individual files are copied into the project's first folder. `Budget` already has a `notes.txt`, and a dragged file never replaces an existing one, so the copy is saved as `notes (1).txt`. If `notes.txt` and every numbered name up to `notes (19).txt` had been taken, the file would not have been copied.
2. **A folder named `Forecasts`.** Folders aren't copied. `Forecasts` is mounted as an additional project folder.
3. **`march.pdf` from `Receipts`.** It is already inside one of the project's folders, so it stays where it is.
4. **`totals.xls`, 12 MB.** It is copied into `Budget`, and its size is within the 50 MB that Claude reads for an individual file.

All four are handled. Had some items failed, the app would have named up to three and counted the rest. Had one been a `\\server\share` path, none of the items would have been added.

During a task, Sam opens `totals.xls` twice, and Cowork asks his permission on both occasions. It asks every time for a Microsoft Office or OpenDocument file that can contain macros, a group that includes `.xls`, `.docm` and `.odt`. `march.pdf` falls under the rule for other files: Cowork asks at most once per task, the first time he opens the file in another app.